**Hi! I want my web app to greet people by name after they log in through Claude, and later send them a welcome email. Right now I only ask for `openid`. What am I missing?**

You're missing two scopes, which are the permissions your app lists in the request's `scope` parameter. With signing in with Claude, a beta feature, `openid` gives you an ID token identifying the person who signed in. Adding `profile` puts the person's name in that ID token, and adding `email` puts their email address in it.

Keep `openid` in the list, because `profile` and `email` both need it:

```
openid email profile
```

For the greeting alone, `openid profile` would do. The welcome message is what calls for `email`.